**Can I see our rate limits for just claude-opus-5-6?**

*And does that differ if I only care about one workspace? Python SDK.*

The Admin API has two rate limit reports. One covers the organization, and the other covers a single workspace whose ID you pass in:

```python
client.beta.organization.rate_limits.list(model="claude-opus-5-6")
client.beta.organization.workspaces.rate_limits.list("wrkspc_...")
```

The first line is the organization report narrowed to `claude-opus-5-6`. The reports take two optional filters, `model=...` and `group_type=...`. Both lists support pagination, so iterate over them like any other Admin API list and don't assume that one response holds everything. Anthropic SDK releases from August 26, 2026 on include these methods.